# Code review: a bootstrap configuration for Claude Platform on AWS

A teammate proposes this Claude Desktop JSON for bootstrap remote configuration, as part of moving inference to Claude Platform on AWS:

```json
{
  "inference": {
    "region": "<string>",
    "workspace": "<string>",
    "credential": {
      "apiKey": "<string>"
    }
  },
  "artifacts": {
    "designSystems": {
      "enabled": true
    },
    "claudeEnabled": true,
    "connectorsEnabled": false
  },
  "otlp": {
    "usageTags": [
      {
        "name": "team",
        "values": ["platform", "design"],
        "required": true
      }
    ]
  }
}
```

**Provider.** Confirm that `inferenceProvider` is `anthropicAws`. That value, and `anthropicGoogleCloud` for Claude Models on Google Cloud (Anthropic managed), first appeared in v19.9903.0 (2026-12-10). The v19.9903.1 release of the same date changed no configuration.

**Inference block.** The nesting is right, with `apiKey` inside `credential`. For devices managed by plist or registry, the AWS string keys are `inferenceAnthropicAwsRegion`, `inferenceAnthropicAwsWorkspaceId` and `inferenceAnthropicAwsApiKey`. The `inference` shape also has a `projectId` field. Google Cloud's MDM keys are `inferenceAnthropicGoogleCloudProjectId` for the Google Cloud project ID and `inferenceAnthropicGoogleCloudWorkspaceId` for the Claude workspace ID. All five were added in v19.9903.0.

**Artifacts block.** These three booleans also date from v19.9903.0. Their MDM names are `artifactsDesignSystemsEnabled` (allow design systems), `artifactsClaudeEnabled` (allow Claude in artifacts) and `artifactsConnectorsEnabled` (allow artifact connectors). Record in the change description that design systems were beta in that release, and that v19.28495.1 (2026-12-15) took them out of beta.

**Usage tags.** `usageTags` sits under `otlp` in JSON, as written. It is an `object[]` whose items have `name`, `values` and `required`. Mark it as beta. It came with v18.57950.1 (2026-12-08), whose notes cover 18.57950.0 as well.